**Which PandaDoc Skill Fits the Question? A Decision Guide**

The PandaDoc plugin in the Claude marketplace includes several skills, which are ready-made routines for particular tasks. This guide matches five common needs to the skill whose listed description covers them.

**You want to know how a PandaDoc feature works or how to configure it.** Choose `pandadoc-documentation`. It handles product questions and developer questions, and it draws its answers from the current PandaDoc Help Center and developer documentation.

**You need a new document or template with a designed layout.** Choose `pandadoc-html-design`. The design is written as HTML and checked to confirm that it converts into editable content. Every error and every warning from that check is fixed first, and only then is the document or template created.

**You are asking which person is holding up a document.** Choose `pandadoc-engagement-tracker`. For documents that are out, it shows progress per recipient: the people who have signed, the people who have not, the order, and the documents that have stalled. If you ask, it will remind or fix signers.

**You want numbers for the signing pipeline as a whole.** Choose `pandadoc-signing-velocity`. Its report counts documents by status and gives the average time to sign, the value in flight and the documents that are stuck. The calculation is done client-side, and the report names its method and sample size.

**Your concern is contracts that are about to renew or run out.** Choose `pandadoc-renewal-radar`. It works on signed contracts and lists counterparty, value and days remaining, using extracted fields such as renewal type, term lengths and the renewal action deadline.